A newsroom fact-gathering tool lists dozens of workers in one flat column. Editors want them grouped by the job that launched them, and the developer has been guessing from creation times.

Claude Managed Agents dynamic workflows (beta, header `managed-agents-2026-04-01`) supply a direct key. Each job is a workflow run with a `workflow_run_id`, which starts with `wrun_`, and each worker is a thread, one agent's own event stream. A thread created for a run carries that run's `workflow_run_id`. The `session.thread_created` event announcing the thread carries it as well, so the tool can place a worker in the right group as soon as it appears.

For every other thread, and for the `session.thread_created` that announces it, `workflow_run_id` is `null`. The tool groups on non-null values and shows the remaining threads separately as belonging to no run.